`DELETE /v1/user_profiles/{id}` is refused with a `400` for as long as the end customer's user profile is attached to a Claude Platform workspace that hasn't been archived. Every workspace with that profile attached has to be archived before the delete can succeed. Archiving has lasting effects: it can't be undone, it stops all requests through the workspace, and you can no longer reach the workspace's files or batch results.